On the developer's laptop, a conference-speaker assistant attaches slide decks to submission forms without trouble. In production the browser runs in a container that can't see the app's storage, and the same file locations mean nothing there.

The optional `file_upload` member of the browser use tool (`browser_toolset_20260801`, enabled through `configs`, here with `claude-sonnet-5-6` on the Messages API) covers both setups with two inputs.

`paths` are file paths on the filesystem of the executor, the code that runs the browser calls. They suit deployments where the executor can read the application's files directly, the same condition under which a download's `path` is populated.

`document_ids` identify files the application has staged for the browser, for deployments where it can't. The application defines what the identifiers mean. In production, it stages the deck, assigns an identifier and scopes resolution as it would for `paths`: only to files staged for this task.